**Q: After my Python SDK agent compacts its history, I need customer names and team assignments to survive. Can I control what the summary keeps?**

Yes, through the `summary_prompt` key of `compaction_control`, used with `tool_runner` in the Anthropic Python SDK. It supplies a custom prompt that guides how the summary is written, which helps when specific information must be preserved. The Claude Cookbook's customer service example of November 24, 2025 asked for completed tickets, progress status and next steps. A condensed version:

```python
compaction_control={
    "enabled": True,
    "summary_prompt": """Create a focused summary that preserves:
1. COMPLETED TICKETS: ticket ID, customer name, category, priority, team, outcome
2. PROGRESS STATUS: tickets completed and remaining
3. NEXT STEPS: continue processing the next ticket
Wrap in <summary></summary> tags.""",
}
```

This is SDK-based compaction; server-side compaction is recommended for Opus 4.6.